**What Terraform can read about an Anthropic Workspace**

A Terraform configuration can read a Workspace's identity (`id`, `name`, `display_color`), its timestamps (`created_at`, `archived_at`), its encryption-related values (`compartment_id`, `external_key_id`), its data residency configuration (`data_residency`), its user-defined labels (`tags`) and its attached user profile (`user_profile_id`). These ten values make up the full set of read-only attributes on the Anthropic Terraform provider's `anthropic_workspace` data source.